For a blood drive announcement, a hospital volunteer coordinator wants a heart animation in Slack. His first attempt is lopsided, and its pale pink fades into the background.

Both problems are covered by the slack-gif-creator skill, Anthropic's toolkit for animated Slack GIFs in the anthropics/skills repository. On color, the skill advises vibrant, complementary colors, attention to the overall composition, and contrast: dark outlines on light shapes, light outlines on dark shapes. A pale heart therefore calls for a dark outline.

Hearts and snowflakes count as complex shapes. For these the skill advises combining polygons and ellipses, which are drawn with `draw.polygon` and `draw.ellipse` from the PIL imaging library. It says to calculate points carefully for symmetry, which addresses the lopsided look. It also recommends adding details: a heart can have a highlight curve, and snowflakes have intricate branches.